A consumer-goods company has decided to pursue infringers more aggressively, and its general counsel needs her AI setup to reflect that without silently losing what she recorded earlier. She uses the ip-legal plugin from Anthropic's anthropics/claude-for-legal repository, whose cold-start-interview skill wrote her practice profile, the document describing how her team does IP work. To update it she can run:

```
/ip-legal:cold-start-interview --redo
```

She can also ask explicitly, with words such as "let's redo the interview" or "my enforcement posture changed." In either case the skill tells Claude to interview her again and show a diff before overwriting `~/.claude/plugins/config/claude-for-legal/ip-legal/CLAUDE.md`. The diff sets the new answers against the existing profile, so she sees the changes before the old version is replaced.